The runbook for a Claude-based warranty-claims assistant has a gap under "who can delete review files." The appliance maker holds its own Amazon S3 bucket with Enterprise Frontier Safeguards (EFS), and a new hire has been asked to fill the gap.

In the CloudFormation template, the review role splits its powers by source identity, the label naming a session's job. Deletion belongs to `anthropic-efs-review-removal` alone. That identity has two S3 actions, `s3:ListBucketVersions` and `s3:DeleteObjectVersion`, covering `review-cases/*`, `review-summaries/*` and `review-notices/*`. The identities `anthropic-efs-review-cases` and `anthropic-efs-review-responses` cannot delete, and each holds every other grant of the role.

A deny statement, `OnlyNamedRolesMayRemove`, refuses the removal identity to any caller except these two Anthropic roles:

```yaml
aws:PrincipalArn: ["arn:aws:iam::804820989669:role/anthropic-review-broker-cases", "arn:aws:iam::804820989669:role/anthropic-review-broker-aws"]
```